**How to turn Promptfoo results into pass rates for Claude summaries (Python)**

The Claude Cookbook guide "Summarization with Claude" (published August 7, 2024) tests summarization prompts with Promptfoo, an open source LLM evaluation toolkit, and analyzes the output with pandas in Python. These steps follow its method.

1. Load the results with `pd.read_csv("data/results.csv")`. The file checked in with the guide is a recorded run comparing two older models, Claude 3.5 Sonnet and Claude 3 Haiku.

2. Split each result cell into a PASS/FAIL label and a numeric score. A cell that does not match the pattern yields `"UNKNOWN", 0.0`.

```python
import re
import pandas as pd

df = pd.read_csv("data/results.csv")

def extract_result(text):
    match = re.search(r"\[(PASS|FAIL)\]\s*\((\d+\.\d+)\)", str(text))
    if match:
        return match.group(1), float(match.group(2))
    return "UNKNOWN", 0.0

for col in df.columns[2:]:
    df[f"{col}_result"], df[f"{col}_score"] = zip(*df[col].apply(extract_result), strict=False)
```

3. Find the column for each model and prompt. Column names follow the form `[{model}] prompts.py:{prompt}_result`, where `model` is the provider label. The recorded run uses "3.5 Sonnet" and "3.0 Haiku". If you run the eval again, switch to the provider labels in `evaluation/promptfooconfig.yaml`, which are "Sonnet" and "Haiku".

4. Compute the pass rate of each pair as `(df[col] == "PASS").mean()`, the share of rows labeled PASS.

5. Inspect the outcome in three ways: a grouped bar chart of pass rates by model and prompt, a seaborn box plot of the `_score` columns, and a table of summary statistics from `describe()`.